The ribosome stalling complex and the Oxytricha germ-line nucleus are two basic science examples in the Optimization Function Selection skill of Anthropic's bio-research plugin. The skill rates the ribosome stalling complex high on generality and medium on learning: it updates understanding of translation, a fundamental process that is universal. It rates the Oxytricha work medium on generality and high on learning, because the genomic acrobatics may not be common to other organisms but the elegant mapping taught a lot. As a bonus, it may yield tools for genome editing.